**There's a `retry-after` on the Compliance API 503 about session tags. Sleep exactly that long each time, or move to the next page?**

Treat the header as a floor, and stay on the same page. The local session endpoints (for sessions that run on users' machines) return this `overloaded_error` when the API cannot read a session's tags:

```text
The tags of one or more sessions can't be read right now. Try again after the number of seconds in the `Retry-After` header.
```

Retry with exponential backoff, making sure each wait is at least the number of seconds in `retry-after`. Do not advance your `page` cursor. If the error shows up again across runs, contact your Anthropic representative and pass along the `request-id` response header.